A security lead named Tomasz ships a subagent (a separate assistant that Claude can hand a task to) in his Claude Code plugin, `my-plugin`. The file is `agents/review/security.md`, but his colleagues all call the job "the audit". He would like the agent to carry that word, and he'd rather not rename a file that his team's notes point to.

The frontmatter `name` field does this. For a plugin agent in a subfolder of `agents/`, `name` replaces only the file-name segment of the scoped name:

```markdown
---
name: audit
description: Reviews code changes for security issues.
---

Read the changed files and report injection and authentication risks.
```

Saved as `agents/review/security.md`, this agent loads as `my-plugin:review:audit` instead of `my-plugin:review:security`. The plugin prefix and the `review` segment both stay, so Tomasz can't use `name` to shorten it to `my-plugin:audit`. Claude Code ignores a `name` longer than 256 characters.